**I'm writing a C# library that attaches to existing Claude Managed Agents sessions by ID. Callers won't tell me how each session was configured. How do I pick the right way to answer tool calls?**

Read it from the session response. Claude Managed Agents (beta) reports the async tools setting there as `AsyncTools` in C# and Go, `asyncTools` in Java and PHP, and `async_tools` elsewhere. Async tools let the agent keep working while tool calls run, so your library should answer each call on its own event instead of waiting for `session.status_idle`. A session created with the setting on has the type `enabled`.

Write the check leniently. The field can hold a `Type` (`type` outside C# and Go) or another field that your code doesn't recognize, and your library should keep working when it does.